An advisor using Anthropic's Claude for Financial Advisors plugin can start an intake by uploading a prospect's files instead of having connected tools searched. The finished documents may still be headed for a CRM contact, so a search happens later. Claude is instructed to check for a CRM's tools and, if one is connected, to search it for the prospect and confirm the match, asking which is the book of record when two CRMs are present. This lookup opens Step 5, the CRM step of the prospect-intake skill.